**`name` on `anthropic_federation_rule`**

`name` is a required string argument of `anthropic_federation_rule`, the resource in the public beta Anthropic Terraform provider that binds an external OIDC identity to Anthropic. It is a slug identifier, made of lowercase letters, digits and hyphens. The slug must be unique within the organization, and a duplicate name returns 409. The resource's example usage sets it as follows:

```terraform
name = "prod-deploy-pipeline"
```